So that webhooks arrive at the right module, the URL entered for each event subscription must point at that module's receiver port, and its path should contain `/zoom/events`. The port rule is stated as a "must" and the path rule as a "should". Both apply when wiring Zoom Marketplace subscriptions for an app built on Zoom Rivet, and both are given by the rivet-sdk skill in the Zoom plugin from the anthropics/knowledge-work-plugins repository.